**Loading several Claude Code plugins from one parent folder**

A developer who keeps multiple plugins side by side in one directory can point Claude Code at the parent. Since version 2.1.265, released September 8, 2026, every child folder with a manifest loads, so the manifest is what qualifies a child. The running session also notices when a child is dropped in or taken out. The flag that accepts the parent folder is `--plugin-dir`:

```bash
claude --plugin-dir ./team-plugins
```